**Q: How do I hide the no-API-key Console option in Claude Code on the laptops we manage?**

Deploy the `forceLoginOrgUUID` setting in Claude Code's managed settings to each developer's machine with your device management tooling, and set it to your Claude Console organization ID, which you can find at platform.claude.com/settings/organization. Claude Code then stops offering the keyless sign-in, which is the route that stores an OAuth token as an Anthropic profile instead of creating an API key.

Sort out roles first. Every developer needs a Console role that can create API keys, such as Claude Code or Developer, before the rollout. Once `forceLoginOrgUUID` is on the machine, a developer without such a role can't sign in to Console at `/login`.